Midway through tuning a Claude-powered product-description writer, a developer corrects a bug in her eval's grader. Her script is about to replace all the old grades with new ones, and she wants to know whether her earlier rounds still count.

The `/claude-api hillclimb` workflow, for iterating on a Claude app against a fixed eval, puts a check before that overwrite. Every variant (each version tried so far) is re-graded from stored outputs, and old grades are compared with new ones on two questions: how many cases moved, and whether the ranking of variants changed.

The loop can continue when two conditions both hold. The previous best variant is still the best, and its lead over the baseline, the starting version, has held. If her leading variant passes both checks, she writes the new grades in place and carries on.